One early step on Claude Platform on AWS leaves every workspace without safeguards enabled, yet switches on the Compliance API for the organization. Reversing it isn't self-service either: an organization that changes its mind has to go through its Anthropic account team. The step is obtaining access to the Enterprise Frontier Safeguards (EFS) beta, and an Organization Admin still has to turn EFS on workspace by workspace afterward.